# Worked example: an MCP email reply tool with pre-filled elicitation fields

This example follows the Model Context Protocol (MCP) proposal SEP-1034 (created 2025-07-22, Final), which added default values to string, number and enum fields in elicitation. Elicitation lets a tool request information from the user on demand, so that its parameters need not cover every case.

**Starting point.** A Python tool that replies to an email thread without elicitation takes recipients as arguments:

```python
def reply_to_email_thread(
    thread_id: str,
    content: str,
    recipient_list: List[str] = [],
    cc_list: List[str] = []
) -> None:
```

An empty `recipient_list` could mean "no recipients" or "use defaults", and the combinations require complex logic.

**Step 1: shrink the signature.** With elicitation, only the thread and an optional message remain:

```python
def reply_to_email_thread(
    thread_id: str,
    content: Optional[str] = ""
) -> None:
```

**Step 2: look up the participants.** The code reads them from the original thread and uses them as suggested values.

**Step 3: request the form.** Each property of `requestedSchema` in the `elicitation/create` request carries its own `default`, shown here in TypeScript:

```typescript
const response = await client.request("elicitation/create", {
  message: "Configure email reply",
  requestedSchema: {
    type: "object",
    properties: {
      recipients: {
        type: "string",
        title: "Recipients",
        default: "alice@company.com, bob@company.com"
      },
      cc: {
        type: "string",
        title: "CC",
        default: "john@company.com"
      }
    }
  }
});
```

**What the user sees.** That depends on the client. Under SEP-1034, a client that supports defaults SHOULD pre-populate the Recipients and CC fields with these addresses. A client without that support MAY ignore `default` entirely, in which case the addresses are not pre-filled. SEP-1034 records the design as accepted, and the current MCP specification governs where later changes apply.